**Q: I copied `"allowWrite": ["src/**/*.ts"]` from my Mac srt config to a Linux box. That should behave identically, shouldn't it?**

It won't. On Linux, Anthropic Sandbox Runtime (srt) uses bubblewrap, which binds concrete paths, so glob support is narrower than on macOS. `allowWrite` and `denyWrite` take literal paths there. A trailing `/**` is dropped, so `src/**` simply means `src`. Any other glob in those two lists is skipped, which includes your `src/**/*.ts`. The exception is an entry that is also the name of a path that exists on disk; in that case the literal path is applied. To allow writes to the directory on Linux, name it directly:

```json
{
  "filesystem": {
    "allowWrite": ["src/"]
  }
}
```